**Q: When did Claude Cowork get mobile and web versions, and who got access first?**

Anthropic announced on July 7, 2026 that Claude Cowork was coming to mobile and web. Cowork is the product in which you hand Claude a task and it works on it across your connected tools. The aim of the expansion was for your sessions and files to go wherever you go, on any device. Access started as a beta, which was to roll out over the several weeks after the announcement. Users on the Max plan were first in line, and Anthropic said that more plans would follow.